**New to multiagent in Managed Agents. If I pin only the coordinator to `"us"` and leave the other agents in its roster with no geo, is that okay?**

That mix isn't allowed. In Claude Managed Agents, a multiagent roster must be geo-uniform: the coordinator's `inference_geo` pin and the pin of every roster member must all be the same value or all be unset. The pin is the field in each agent's `model` object that selects the geography serving its model requests.

Three arrangements satisfy the rule: every agent on `"us"`, every agent on `"global"`, or no agent pinned. A pinned coordinator with unpinned members fits none of them. For your setup, add the pin to each member's `model` object:

```json
{"id": "claude-opus-5-6", "inference_geo": "us"}
```